At a logistics software firm, code review runs as a pipeline. Claude Sonnet 5 reads the diff and lists problems, then another stage merges duplicates and orders the list before engineers see it. The later stage receives few items, and the first prompt never mentions that anything follows it.

When a code-review harness includes a separate verification, deduplication or ranking stage, the prompt should tell Claude Sonnet 5 explicitly that its job at the finding stage is coverage and that it should leave filtering alone. Claude Sonnet 5 might otherwise apply any stated bar itself and withhold bugs that it identified. Anthropic's recommended wording includes this sentence, which fits the firm's first stage:

```text
Your goal here is coverage: it is better to surface a finding that later gets filtered out than to silently drop a real bug.
```

Requesting confidence and estimated severity per finding helps the downstream ranking.